JSON outputs and strict tool use both take a schema on the Claude API, and both use the same grammar pipeline. Strict tool use is enabled by this setting on a tool:

```json
{ "strict": true }
```

The two features support standard JSON Schema with one shared set of limitations, so a keyword such as `oneOf` is rejected in either place. Some rules and limits differ on Claude 5.5 and earlier models.